Priya runs several coding agents on one project, and each needs to remember who it is, which task it owns and whom it reports to. The plugin-settings skill in the plugin-dev plugin (repository anthropics/claude-plugins-official) calls this the "Agent State Management" pattern. A per-project settings file keeps the agent's state and configuration in YAML frontmatter, the block between the `---` markers, and the markdown body holds the task assignment with its success criteria. The skill's example is `.claude/multi-agent-swarm.local.md`:

```markdown
---
agent_name: auth-agent
task_number: 3.5
pr_number: 1234
coordinator_session: team-leader
enabled: true
dependencies: ["Task 3.4"]
---

# Task Assignment

Implement JWT authentication for the API.

**Success Criteria:**
- Authentication endpoints created
- Tests passing
- PR created and CI green
```

Hooks can read these fields to coordinate the agents.